# Standup notes: one request builder, five destinations

A team maintains a Python helper that builds keyword arguments for Claude requests. It attaches server-side refusal fallbacks, the beta feature that re-runs a declined request on another model in the same call. The current version looks like this:

```python
def fallback_kwargs():
    return {
        "betas": ["server-side-fallback-2026-06-01"],
        "fallbacks": "default",
    }
```

**Item 1: mismatched beta and form.** Priya pointed out that `server-side-fallback-2026-06-01` covers only the array form of `fallbacks`. The scalar `"default"` requires `server-side-fallback-2026-07-01`. The helper can either keep the June value and pass an array such as `[{"model": "claude-opus-4-8"}]`, or change to the July value. Decision: change to July.

**Item 2: computing the beta date.** Marco proposed building the string from a configurable date so that upgrades need no code change. This was turned down. Apart from the 2026-06-01 and 2026-07-01 values, every `server-side-fallback-*` string gets a 400 from the Claude API, so the value stays a constant.

**Item 3: where the helper is called.** It is currently applied everywhere, which is wrong for most destinations.

- The nightly job uses the Batches API, which rejects `fallbacks`. The helper is removed from that path.
- Amazon Bedrock, Vertex AI and Microsoft Foundry have no server-side `fallbacks` parameter.
- A planned deployment targets Claude Platform on AWS, where the docs do not list the parameter, so the team will not count on it.

**Item 4: replacement.** Lena will register `BetaRefusalFallbackMiddleware` on the SDK clients for Bedrock, Vertex AI, Foundry and Claude Platform on AWS. That middleware handles refusal fallback on the client side.

**Actions.** Priya updates the beta constant, Marco strips the helper from batch code, and Lena adds the middleware.